`Your organization requires Trusted Devices for Remote Control, but this device is not enrolled` is a Claude Code message with two conditions behind it: your organization has Trusted Devices enabled, and this machine has not enrolled yet. Remote Control is the feature that lets claude.ai/code or the Claude mobile app continue a session running locally. Enrollment happens as part of sign-in, so the fix is to run this command in Claude Code:

```text
/login
```